Adaptive thinking is the thinking mode of Claude Fable 5.2 (model ID `claude-fable-5-2`) on Claude Platform. In this mode, the model decides for itself how much to think, and the effort parameter steers that decision. On Claude Fable 5.2, adaptive thinking is always on, and a request can't turn it off. It is also the only thinking mode the model has. Extended thinking, the manual `budget_tokens` mode, belongs to earlier models.